Hitting a rate limit on one connected tool during a multi-tool search still leaves results to deliver. Claude should hand back what the other tools found, mention that the limit was encountered, and suggest that the search be retried later. That handling is written under the label "Rate limited" in the fallback strategies of `search-strategy`, a skill in the enterprise-search plugin from the anthropics/knowledge-work-plugins repository on GitHub.